An irrigation planner for farms runs a soil-moisture model through async tools on the Claude Messages API, where a slow call is answered with `status: "running"` and finished later. Its history ends with an update, "Job 9: north field needs 12 mm", when the farmer cancels. Claude hasn't responded to that update, and the developer's code is about to append a `failed` result behind it.

When no response from Claude follows a call's last result in `messages`, the `failed` result replaces that last result instead of becoming a second one. Since the replaced block is a progress update, its output must move into the new block, or it's lost:

```json
{
  "type": "tool_result",
  "tool_use_id": "toolu_01",
  "content": "Job 9: north field needs 12 mm. This tool call was stopped before it finished. Its outcome is unknown.",
  "status": "failed"
}
```

Had Claude already responded to the update, the `failed` result would simply be added.